The network requirements of MCP tunnels on Claude Platform (research preview) differ by component. The setup component contacts `api.anthropic.com` on 443 TCP, and it does so during provisioning and token rotation. At runtime, cloudflared connects to the tunnel edge at `198.41.192.0/19` and `2606:4700:a0::/44` on port 7844, over TCP and UDP. The proxy, also at runtime, reaches your upstream Model Context Protocol (MCP) servers on whichever ports they are configured to use.